**What each install stage hands to the next: self-hosted Claude Managed Agents on Kubernetes**

Installing self-hosted Claude Managed Agents on a Kubernetes cluster is a chain in which each stage produces something that a later stage uses.

*Images come first.* You build three of them yourself and push them to a registry that the cluster can pull from. `REGISTRY` is that registry, `PLATFORM` is the nodes' architecture, and `TAG` is the release's version:

```bash
docker buildx build --platform "$PLATFORM" -f kubernetes/server/Dockerfile -t "$REGISTRY/cma-server-image:$TAG" --push .
docker buildx build --platform "$PLATFORM" -f kubernetes/dispatcher/Dockerfile -t "$REGISTRY/cma-dispatcher:$TAG" --push .
docker buildx build --platform "$PLATFORM" -t "$REGISTRY/cma-sandbox:$TAG" --push kubernetes/sandbox
```

*The database follows.* A PostgreSQL administrator, using `psql` for example, creates a role and a database, putting the generated password `PG_PASSWORD` where the dots are:

```sql
CREATE ROLE cma_server LOGIN PASSWORD '...';
GRANT cma_server TO CURRENT_USER;
CREATE DATABASE cma_server OWNER cma_server;
```

The role and database names reappear as `user=cma_server dbname=cma_server` in `database.url`, a setting in the server's values file, `cma-server-values.yaml`.

*The server chart consumes both.* After the namespaces, Secrets, and dispatcher certificate exist, you install it and read a job's log:

```bash
helm install cma-server kubernetes/server/chart --namespace cma-server -f cma-server-values.yaml --wait
kubectl -n cma-server logs job/cma-server-environment-default
```

This stage creates the environment `default` and writes its key into the Secret `cma-environment` in the namespace `cma`. The log is a single line beginning `filled Secret cma/cma-environment`. When a first `helm install` fails, remove that release with `helm uninstall` before you repeat it.

*An address lookup precedes the sandboxes.* This install gives sandboxes access to the public internet, and a cluster's API endpoint usually has a public address, so sandboxes could reach it. On Google Kubernetes Engine, `gcloud container clusters describe my-cluster --format 'value(endpoint)'`, run with your cluster's name, prints that address. Listing it under `egress.clusterCIDRs` in the sandbox install blocks it.